**Q: We enabled HIPAA on Claude Enterprise but never applied the separate HIPAA configuration. I assumed Claude Code and Cowork would be locked until we did. Why can people still use them?**

They aren't locked. In an organization that has enabled HIPAA but hasn't applied the HIPAA configuration, members can still use Claude Code and Cowork wherever an Owner has them turned on. The configuration is the setting that brings both products in local mode, on a member's own computer, under your Business Associate Agreement (BAA).

Without it, Cowork is not covered, and neither is Claude Code without zero data retention (ZDR) for Claude Code. Claude Code in the terminal and the Code tab of Claude Desktop is covered through ZDR, which is available for qualified accounts only. Keep protected health information out of anything uncovered.